One mistyped letter in a beta name is enough to turn a Claude API request into an error. If a call to `POST /v1/messages` means to enable the context editing beta, `context-management-2025-06-27`, but misspells it, the `anthropic-beta` header holds an invalid name:

```http
anthropic-beta: context-managment-2025-06-27
```

The response has HTTP status `400`, and the `type` inside its `error` object is `invalid_request_error`. A correct name can draw that response too, when the organization lacks access to the beta.